**Sharing changed source code of a GPLv3 program**

Someone who changes a GPL-licensed program and passes on its source code has to license the whole work under the same license to anyone who comes to possess a copy, however the parts are packaged. Prominent notices are also required: one saying the work was modified and giving a relevant date, another saying it is released under the license and any section 7 conditions. The section 4 terms for verbatim copies apply as well. These conditions are among those in section 5 of the GNU General Public License v3.0, the FFmpeg 7.0.2 license printed in the third-party notices of Anthropic's anthropics/skills repository.